**Design note: overnight moderation of product reviews with Claude**

*Context.* A marketplace collects buyer reviews during the day and publishes them the next morning. No buyer waits on a verdict, so real-time moderation isn't necessary. Each review must still be checked against a list of unsafe content categories, such as Hate, Privacy and Violent Crimes.

*Decision.* The overnight job moderates reviews in batches through the Claude API. Batching here means placing many reviews in the context of one prompt and asking Claude which of them should be moderated. The motive is cost: grouping messages is a way to spend less when an immediate decision isn't required.

*Shape of the code.* The job follows the Python function `batch_moderate_messages(messages, unsafe_categories)` from Anthropic's content moderation guide. That function writes a single user prompt holding both the messages and the categories, and it handles the whole group with one `client.messages.create` call. With `client` as a Python SDK client and `assessment_prompt` as the combined prompt, the request is:

```python
response = client.messages.create(
    model="claude-haiku-4-5-20251001",
    max_tokens=2048,
    messages=[{"role": "user", "content": assessment_prompt}],
)
```

A group of reviews therefore produces one request, whereas single-message moderation would send one request per review.

*Risk.* The number of reviews per call involves a tradeoff. Bigger batches can cut costs further, but they might also bring a slight decrease in quality.

*Open item.* The batch size is not fixed in this note, because finding the best value for a particular workload might take experimentation. The team will try several sizes on past reviews and compare cost against the quality of the moderation decisions before choosing one.